**Changing instructions between interview rounds**

Mock interviews on a career-prep site run in three rounds: small talk, a coding exercise, then feedback. On Claude Sonnet 4.6, the developer ended the chat after each round and opened a fresh one with a pasted recap, just to give Claude new instructions and a code-running function.

Claude Sonnet 5.6 makes the restart unnecessary. With the Messages API, the site can add a system message partway through the conversation when a round begins. It can also change tools partway through, an ability that is in beta. Both are new for code coming from Claude Sonnet 5, Claude Sonnet 4.6, Claude Sonnet 4.5, Claude Sonnet 4 or Claude Haiku 4.5.

One caution applies at the feedback round. Just dropping the tool from the request counts as an edit to earlier turns, so the site should remove it with the beta `tool_removal` block.